**Worked example: marking down slow movers with `merchant_agent_sdk`**

Suppose a host application embeds the merchant agent from Anthropic's anthropics/commerce-agents repository, using its Claude Agent SDK runtime, and an operator wants slow-selling items marked down. The package README shows this pattern:

```python
from claude_agent_sdk import ClaudeSDKClient
from merchant_agent_sdk import make_options, run_turn

options, toolset = make_options(backend=MyMerchantBackend())     # backend defaults to the mock
async with ClaudeSDKClient(options=options) as client:
    result = await run_turn(client, "Mark down the slow movers", toolset=toolset)
    result.text          # the reply
    result.ui            # [{"component": ..., "payload": ...}] to render
    result.tool_calls    # tool names in call order
    for change in toolset.pending_host_approvals():              # staged, no mark yet
        if operator_approved(change):                            # your surface
            toolset.host_approve(change.change_id)               # then ask the agent to apply it
            ...
            toolset.host_clear(change.change_id)                 # and clear the mark once that turn returns
```

`make_options` returns two things: options for `ClaudeSDKClient` and a toolset that `run_turn` takes. Beyond `backend`, it accepts `config`, `session_id`, `merchant_id`, `operator`, `max_turns` and `skills_dir`, the last naming a project's own skills directory to use in place of `../skills`. The backend stamps `operator` on the changes this conversation stages.

Once `run_turn` returns, the host has the reply in `result.text`, the tool names in call order in `result.tool_calls`, and component-and-payload items in `result.ui`. In this runtime, unlike the Messages API one, UI arrives after the turn, and that includes the preview card for a staged change. Staged changes are read from `toolset.pending_host_approvals()`, not from a stream event.

That call lists changes that are staged and carry no approval mark yet. `operator_approved` stands for the host's own approval surface. For each change the operator accepts, the host marks it with `host_approve`, asks the agent to apply it, and removes the mark with `host_clear` after that turn returns.